**Claude for Excel: diagnosing the #REF! error in E15**

Claude for Excel, available on all paid plans, can investigate a specific broken formula. The Claude Academy HR headcount planning tutorial uses this prompt: "There's a #REF! error in cell E15 on the Headcount tab. What's causing it and can you fix it?" Claude traced the error, which was cascading through the model, to a deleted cell reference. It then analyzed the pattern in nearby cells to work out what the value should be.